**`/etc/request-key.d/dns_resolver.conf`**

`/etc/request-key.d/dns_resolver.conf` turns off the kernel's own DNS lookups on a Linux VM that runs a Claude Code self-hosted runner under the egress rule for the self-hosted Agent Proxy (public beta). Create it with mode 644:

```bash
echo 'create dns_resolver * * /bin/false' | sudo install -D -m 644 /dev/stdin /etc/request-key.d/dns_resolver.conf
```

The change has a side effect: SMB DFS links and NFS referrals can no longer resolve host names on that VM. Like the other kernel settings for the rule, it goes in the VM image, or you reboot before starting the runner.